Students on a debate practice site are meant to read how Claude weighed both sides of a motion. The developer finds `thinking` blocks in the Claude API responses, but each carries only a signature and no words.

The `display` setting inside the `thinking` parameter decides what text those blocks hold:

- `"omitted"` returns blocks with a signature and no text. Many models default to it, and it matches this symptom.
- `"summarized"` is the value to set when the thinking field is empty.
- `"titles"`, in beta, gives thinking titles to streaming requests only, and not every block gets one.

The site should set `display` to `"summarized"`. It should also tolerate an occasional blank, because Claude Opus 5.6 and Claude Sonnet 5.6 can still return an empty block under that value.